**Is it realistic to hand Claude a job that outlasts one session?**

*Older models I tried lost the thread on multi-stage work. I've a large codebase port in mind and expect the same. Has anything changed?*

Claude's latest models handle long-horizon reasoning, meaning tasks that stretch over extended sessions, with strong state tracking. They stay oriented through incremental progress: steady advances on a few things at a time, without attempting everything together.

The strength shows most across multiple context windows or task iterations. Claude can work on part of your port, save the state, and continue in a fresh context window. If your agent harness compacts context or lets Claude save it to external files, consider saying so in the prompt, since Claude might otherwise wind down near the limit.